A product designer is testing how Claude's financial planning answers look in a chat window. He expects any "check this" section to arrive as a highlighted box with a warning symbol, and he fears it will alarm people.

Anthropic's discernment-nudge skill, available in the anthropics/skills GitHub repository, rules that styling out. Its "nudge," two or three follow-up questions placed after an answer the user may act on, is plain text only. The skill tells Claude to use no blockquote, no headings, no extra framing, no HTML and no emoji. What remains is the lead-in line "A few things worth a second look:" followed by plain bullets. The stated reason is tone: the nudge "should read as a light suggestion, not a boxed warning."